Embedding ThoughtSpot content in a web application can be done with the Visual Embed SDK, and a plugin in the Claude marketplace offers guidance on that work. The plugin is ThoughtSpot Spottercode, which covers ThoughtSpot developer documentation. Among the items it includes, the one that gives guidance on embedding through the Visual Embed SDK is `get-visual-embed-sdk-reference`.